Before coding a loop that watches Claude Messages API responses for tool calls, consider how much of it is routine: executing each tool that Claude asks for, putting the output into the right format, and keeping the conversation up to date. All three are handled automatically by the tool runner, which is why most Claude tool use implementations should rely on it instead of a hand-written loop.